# Questions and Answers on commerce-agents and the commerce-builder Plugin

**What is commerce-agents?**
It is the GitHub repository anthropics/commerce-agents, the public reference for commerce agents on Claude. It provides a shopping agent and a merchant agent, each available on the Messages API, the Claude Agent SDK and Managed Agents, along with four vertical examples and a Claude Code plugin.

**Who is its CLAUDE.md written for?**
The file addresses agents working in the repository, and it counts users of the commerce-builder plugin among them.

**What does the plugin contain, and where is it?**
commerce-builder is the repository's Claude Code plugin. Its six skills and four commands are in `plugins/commerce-builder/`, the directory that `.claude-plugin/marketplace.json` points at.

**How are the Python packages installed?**
There are seven packages. `requirements.txt` installs them together with pinned dependencies, `requirements-dev.txt` brings in pytest and ruff as well, and `scripts/install.sh` runs the install.

**Why are there several `tests/` folders?**
Each package has its own. The one at the root is for suites that cross package boundaries and cover both roles on all three paths.

**Can the shopping agent charge a customer?**
No. The design rules state that `checkout` charges nothing.

**Can the merchant agent apply changes by itself?**
No. A merchant write takes effect only through host approval. More generally, writes are provenance-gated and capped in code.

**How is outside content handled?**
Third-party content is treated as fenced data.